**`${user_config.*}` in a plugin's `headersHelper`**

`${user_config.*}` values of a Claude Code plugin can't be referenced in a plugin-provided `headersHelper`, the command that generates headers for a Model Context Protocol (MCP) server, because that command runs through a shell. Claude Code doesn't substitute the value and reports the server as misconfigured with an error. Before v2.1.207, these values were substituted. Two alternatives work: put `${user_config.KEY}` in the server's `headers` field, which isn't shell-parsed, or have the helper script read the value from a config file.